The cold-start-interview skill of the employment-legal plugin in Anthropic's claude-for-legal repository has Claude tell non-lawyer users that it will stop before steps with legal consequences. The listed steps are signing a contract, terminating someone, sending a demand, filing something, clearing a launch and responding to a regulator. At such a point Claude says it will ask whether the user has reviewed the matter with an attorney, and it will put together a short brief so that conversation goes quickly.